A plant with nothing connected can still have a request for quotation processed from an uploaded PDF or an email pasted into the chat. Connections add more: Microsoft 365 supplies mail, attachments and document libraries, while an ERP (Oracle NetSuite or Infor M3) is read for actual cost on closed work orders and for quote history. Prior quotes are the exception, since Infor M3 provides none and documents must supply them. These are the compatibility terms of the customer-inquiry-intake skill in Claude for Manufacturing.